Before reading a service account (a named non-human identity) by ID through the Claude API, a caller has to get hold of an OAuth access token scoped `org:admin`, because the Get Service Account endpoint refuses Admin API keys. Such a token has two possible origins. It can come from a workload identity federation rule, often shortened to a WIF rule, or from logging in with the scope requested explicitly. The login command is:

```bash
ant auth login --scope org:admin
```